**Questions Go developers ask about the method signatures of `client.Messages.Batches`**

The Message Batches API on Claude Platform processes groups of Messages API requests asynchronously. These answers cover the Go SDK's batch service.

*Why is `client.Messages.Batches.Get(ctx, id)` incomplete?* Each service method expects a params struct after the batch ID, including when there is nothing to put in it. The full call is `client.Messages.Batches.Get(ctx, id, anthropic.MessageBatchGetParams{})`.

*Can an existing `anthropic.MessageNewParams` value go into a batch request's `Params` field?* No. That field has the type `anthropic.MessageBatchNewParamsRequestParams`. Most field names are shared, so the values can largely be copied across.

*How does a program learn that a batch is done?* It calls `Get` repeatedly, pausing between calls (60 seconds is a workable example), and stops once `batch.ProcessingStatus` equals `anthropic.MessageBatchProcessingStatusEnded`. In the meantime, `batch.RequestCounts.Processing` reports how many requests are still being processed.

*Does result retrieval also need an empty struct?* Yes, `anthropic.MessageBatchResultsParams{}`:

```go
stream := client.Messages.Batches.ResultsStreaming(ctx, batch.ID, anthropic.MessageBatchResultsParams{})
defer stream.Close()
for stream.Next() {
    result := stream.Current()
    fmt.Println(result.CustomID)
}
if err := stream.Err(); err != nil {
    log.Fatal(err)
}
```

*Where is the error return on `ResultsStreaming`?* The method hands back a single value, the stream. `stream.Next()` advances to each result, `stream.Current()` supplies it, and any failure is read from `stream.Err()` after the loop. The deferred `stream.Close()` belongs right after the stream is opened.